**Q: Which X.509 extensions does Anthropic's MCP tunnels quickstart put on the CA, and how long is it valid?**

Three extensions, each passed with `-addext`: `basicConstraints=critical,CA:TRUE`, `keyUsage=critical,keyCertSign,cRLSign` and `subjectKeyIdentifier=hash`. The CA uses an RSA 2048 key, the common name `mcp-tunnel-ca`, and a lifetime of 3650 days. This CA later signs the server certificate that the tunnel proxy uses for inner TLS in MCP tunnels on Claude Platform (research preview). With OpenSSL 1.1.1 or later on macOS or Linux:

```bash
openssl req -x509 -newkey rsa:2048 -nodes \
  -keyout data/ca.key -out data/ca.crt \
  -days 3650 -subj "/CN=mcp-tunnel-ca" \
  -addext "basicConstraints=critical,CA:TRUE" \
  -addext "keyUsage=critical,keyCertSign,cRLSign" \
  -addext "subjectKeyIdentifier=hash"
```

In PowerShell the arguments are identical, with backticks as line continuations.